**Q: Can someone show me a locked-down `docker run` command for a Claude Code or Agent SDK agent?**

Here is one example of a security-hardened configuration:

```bash
docker run \
  --cap-drop ALL \
  --security-opt no-new-privileges \
  --security-opt seccomp=/path/to/seccomp-profile.json \
  --read-only \
  --tmpfs /tmp:rw,noexec,nosuid,size=100m \
  --tmpfs /home/agent:rw,noexec,nosuid,size=500m \
  --network none \
  --memory 2g \
  --cpus 2 \
  --pids-limit 600 \
  --init \
  --user 1000:1000 \
  -v /path/to/code:/workspace:ro \
  -v /var/run/proxy.sock:/var/run/proxy.sock:ro \
  agent-image
```

It drops Linux capabilities, runs as a non-root user, freezes the root filesystem, and caps memory and process count. External networks are cut off, and the mounted Unix socket connects to a proxy running outside the container. Your code appears read-only at `/workspace`.